A community theatre wants its online rehearsal readings pushed out to a streaming site. The volunteer writing the Windows client has three pieces of text from that site and needs to know where each one goes.

For live streaming, the Zoom Video SDK for Windows defines the struct `ZoomVideoSDKLiveStreamParams`. As the Zoom plugin's Windows API reference shows it, the struct holds exactly three string fields:

```cpp
struct ZoomVideoSDKLiveStreamParams {
    const zchar_t* streamUrl;           // RTMP URL
    const zchar_t* streamKey;           // Stream key
    const zchar_t* broadcastUrl;        // Broadcast URL
};
```

The RTMP address belongs in `streamUrl`, the stream key in `streamKey`, and the broadcast address in `broadcastUrl`. Because two of the three are URLs, the volunteer should take care not to swap them: only `streamUrl` is the RTMP one. All three share the type `const zchar_t*`.